Omitting the `thinking` parameter from a Claude Messages API request does not always mean that thinking is off. On four models the omission selects adaptive thinking, so the model decides for itself whether to think and at what length. This "on by default" group holds two Sonnet models, Claude Sonnet 5 (`claude-sonnet-5`) and Claude Sonnet 5.5 (`claude-sonnet-5-5`), along with Claude Opus 5 (`claude-opus-5`) and Claude Haiku 5.5 (`claude-haiku-5-5`).